**When "not stored" means "not stored by Anthropic"**

Under one Claude API data arrangement, data described as "not stored" is absent from Anthropic's storage, while Sealed Safety Data is sent to storage that the customer owns. Its ratings in the feature eligibility tables hold for `api.anthropic.com` and no other endpoint, and it begins to apply only when the customer's setup has taken effect. This arrangement is the beta Enterprise Frontier Safeguards zero data retention, or EFS ZDR.